**Three letters in a budget request**

A developer at a town recycling service asks for funds to build a sorting-advice chat on Claude. The manager circles "LLM" in the request and writes, "What is this, and can it do more than chat?"

LLM is short for large language model. The term covers AI language models that have many parameters and were trained on vast amounts of text data. They handle a variety of useful tasks, among them generating human-like text, answering questions and summarizing information. For the recycling service, that could mean replying to residents, drafting notices and condensing long feedback.

Claude, built by Anthropic, is based on an LLM that received more training afterwards. The model was fine-tuned, meaning trained further on additional data, and trained with RLHF, reinforcement learning from human feedback.